A six-level grading matrix is what Claude uses to propose a severity grade, with a brief rationale, for each community report in this test flow. Before that step it translates the report into clear English and assigns theme tags, and before Claude sees anything, direct identifiers and the most sensitive content are screened and redacted. Grading guidance sits in the Claude Enterprise interface as shared project knowledge. This is how Prosper Global was testing Claude on CARM, its community feedback mechanism.